# Case study: one Compose host holds up a fleet-wide token revocation

A platform team runs the tunnel stack for a Claude Enterprise MCP tunnel in two Kubernetes clusters through Helm and on one Docker Compose host. All three installs share a connect token, the credential that a tunnel client reads at startup and that must be replaced because the client disconnects soon after it expires.

Both clusters move to the new token cleanly. The Compose host does not. Its switch writes the new token to `data/connect-token` and starts a second tunnel client, and that client's logs show `at capacity`.

**Can the Owner revoke now?** The team lead says no. Revoking is an action for an Owner or Primary Owner, and the request should go out only when every install has left the old token. The Compose host's original client still uses it, and an install disconnects when its token is revoked.

**What state is the host in?** The original client continues to serve. Should it restart, it would load the token stored on disk, which is currently the new one.

**How does the engineer respond to `at capacity`?** In the shell used for the switch, where `$NEW` identifies the second client, she proceeds in this order:

1. She reads the logs and removes the second client.

   ```bash
   docker logs "$NEW"
   docker rm -f "$NEW"
   ```
2. She can't resolve the capacity problem immediately, so she stores the old token in `data/connect-token` again.
3. She follows the "The tunnel is at capacity" guidance.
4. She repeats the switch, beginning at **Store the new token**.

This time the check prints `relay authenticated` and the old client is removed. With all three installs on the new token, the lead asks the Owner to revoke the old one.